An evaluation harness for a homework-tutoring app starts each run by listing Claude models. After the `anthropic` Python package is upgraded to 2.0.0, the first version to use Claude API version `2026-10-21`, the run stops with a `TypeError` on that first call, and the type checker marks the same line.

The cause is the `betas` argument, which sends beta headers. `client.models.retrieve()` and `client.models.list()` no longer accept it. The same methods on `client.beta.models` do:

```python
# Before
page = client.models.list(betas=[beta])

# After
page = client.beta.models.list(betas=[beta])
```

If the harness builds its arguments with `anthropic.types.ModelListParams`, that type has lost its `betas` key as well. Results of the beta methods are `BetaModelInfo` objects, where the non-beta methods give `ModelInfo`.